An internal catalog of Claude rate limit groups needs a key that stays fixed. The `models` list is a poor choice, since Anthropic can move a model from one group to another. The entry's own `id` is no better, because each organization gets a different one. One value holds across all organizations and all workspace overrides and is permanent: the `id` nested in the `group` object that the Rate Limits API returns.